Open time, suggested times, the schedule, focus stats, user preferences, org relationships, contacts and Zoom meeting summaries are the subjects named by eight tools in a Claude marketplace listing:

```
find_open_time
suggested_times
get_schedule
focus_stats
get_user_preferences
get_org_relationships
search_contacts
get_zoom_meeting_summary
```

The product that lists these scheduling and lookup tools is Reclaim.ai, which says it brings intelligent time management directly into Claude.